**For tool result clearing, is it just `"trigger": 30000` and `"keep": 3`?**

Both settings are objects that carry a `type` (the unit) and a `value` (the amount). In a `clear_tool_uses_20250919` edit for Claude API context editing (beta, header `context-management-2025-06-27`), write them this way in Python:

```python
{
    "type": "clear_tool_uses_20250919",
    "trigger": {"type": "input_tokens", "value": 30000},
    "keep": {"type": "tool_uses", "value": 3},
}
```

With this edit, clearing starts when the prompt exceeds 30,000 input tokens, and 3 tool uses are retained afterward. A `trigger` can also be expressed in `tool_uses`. One exception applies to async tools: a call that you answered with `status: "running"` is never cleared and isn't counted for `keep` or for a `trigger` in `tool_uses`.